**The `events` argument of `client.beta.sessions.events.send`**

`events` is the list of event objects that the Python SDK method `client.beta.sessions.events.send` delivers to a Claude Managed Agents (beta) session. The session ID is passed first. For a `user.message`, the `content` field is itself a list of content blocks, and a text block has `"type": "text"` plus the `text`.

```python
client.beta.sessions.events.send(
    session.id,
    events=[
        {
            "type": "user.message",
            "content": [{"type": "text", "text": "List the TODO comments in utils.py"}],
        },
    ],
)
```